Delete a Memory, a beta endpoint of the Claude API, can be called with curl against `api.anthropic.com`. The command puts the memory store ID and the memory ID in the URL, uses the `DELETE` method, sets the version and beta headers, and authenticates with the API key as a bearer token:

```bash
curl https://api.anthropic.com/v1/memory_stores/$MEMORY_STORE_ID/memories/$MEMORY_ID \
    -X DELETE \
    -H 'anthropic-version: 2026-10-21' \
    -H 'anthropic-beta: agent-memory-2026-07-22' \
    -H "Authorization: Bearer $ANTHROPIC_API_KEY"
```